**Q: Can an old thinking config block a Claude API model comparison completely, or does it just get ignored?**

It can block the comparison. In one measured Claude migration, a legacy thinking configuration was planted in the request, using a dated budget-tokens shape. The API rejected it outright at the field level, and probes verified the rejection on every Claude model that was current for that migration. The configuration had to be re-authored before any comparison could run at all. When you migrate an older Claude API app, check the thinking settings and other request parameters against the current API surface before you start eval runs whose results you intend to keep.